**Q: A colleague built a handy Claude skill that has our API key pasted into the instructions. Is it OK to share as long as it stays inside the company?**

No. A skill is a set of instructions telling Claude how to do a specific task, and it should never contain API keys or other credentials, whoever it is shared with. When a skill needs authenticated access to a system, it should use a connector, which is how Claude gets access to tools such as Google Drive, Slack, Salesforce or GitHub. Have your colleague remove the key and rework the skill around a connector. Then add the rule to your training for champions (the power users who build skills for their teams) and to your skill-vetting process.